To switch off one of Claude's Google Drive tools entirely, set it to **Blocked**. To let Claude use a tool with no prompt, choose **Always allow**, which stays in effect until you put the tool back on **Needs approval**, the level where every tool that makes changes begins. Team and Enterprise Owners can limit these choices. The three options are the Google Drive connector's **Tool permissions**, reached by opening claude.ai/customize/connectors/yours and choosing **Google Drive**.